**I'm writing a completeness check. Can `<system-note>` contents tell me whether a transcript was trimmed?**

Not reliably, in either direction. In Claude Tag and the new projects experience, `<system-note>` appears inside a `text` block of a Compliance API remote session transcript and holds a note for Claude, such as how to handle the message or what changed in the session.

The transcript can leave out some or all of the text between tags that Anthropic added, and no field marks the omission. The tags remain, so you may see this:

```text
<system-note></system-note>
```

A note with text in it may therefore be only partial. An empty pair doesn't prove that anything was removed either, and people can type these tags themselves. This applies to Claude Enterprise organizations, the only ones with access to the session endpoints.